New campaigns start out paused, and no spend change goes ahead without the user approving it: those are the two conditions a claude.com marketplace listing sets on one Claude plugin's campaign work. Under them, the listing says, the plugin creates and optimizes Sponsored Products campaigns along with keywords, bids and budgets. The plugin, which serves Amazon Ads and Walmart Connect retail media, is Adspirer Retail Ads.